The plan for a film festival's Java backend has two steps: upload the screening schedule for Claude now, then set how long it lasts once the closing date is confirmed. The second step can't be built.

On the Claude Files API, a file's lifetime is decided when it is uploaded. The Claude Java SDK sets it with `expiresInSeconds` on `FileUploadParams`. The value is counted from the upload and can't be changed later, so the developer has to know the duration beforehand:

```java
FileMetadata schedule = client.files().upload(
    FileUploadParams.builder()
        .file(Paths.get("/path/to/doc.pdf"))
        .expiresInSeconds(604800L)  // 7 days
        .build());
```

The value is a whole number of seconds from 3,600 to 7,776,000. It should cover the last screening, because a message that references an expired file fails. Expiry isn't a guaranteed-deletion control. Calling `client.files()` with no beta header needs SDK 2.56.0 or later.